Cancellation, a refund, and a downgrade to an ineligible plan all have the same effect on the monthly Claude API credits included with Claude Max, Ultra, and Team plans. New credits stop when the plan ends. Credits the linked Claude Console organization has already received are not removed and stay usable until they expire. Free, Pro, and Enterprise are plans that aren't eligible for these credits.